**The `session.usage` event**

`session.usage` is a Claude Managed Agents (beta) event that gives a snapshot of a session's cumulative usage and tracked list cost, which is consumption priced at public list rates. It carries the session's token totals, `list_cost`, `active_seconds` (running time) and `server_tool_use` request counts. If the session has a budget, the optional hard spend ceiling, the event includes `budget` too. The event appears in two places: the events list and the session stream.